# Review comments on a Claude API client design

A colleague proposed a client that sends an image to the Claude API, streams text replies, extracts JSON through a tool and records latency. These comments check the proposal against reference answers in the Claude Cookbook's retrieval augmented generation (RAG) guide of July 2, 2024, so they reflect the API as described at that date.

**Image input.** The proposal uploads the image file directly. According to the July 2024 reference answer, images had to be base64-encoded and placed as content blocks inside the `messages` array, not uploaded as files. The formats supported then were JPEG, PNG, GIF and WebP.

**Stream handling.** The proposal appends every text delta, meaning each streamed increment of text, to one shared buffer. A streamed response carries an `index` field that tells the client which content block a given delta applies to. Keep content per block and use `index` to update the right one.

**JSON extraction.** The proposal defines several tools and concentrates on schemas, error handling and tests. Those may be useful, but the reference answer lists three different essentials for getting JSON from Claude through tools: provide a single tool, set `tool_choice` explicitly, and write the tool's name and description from the model's perspective. In the guide's recorded evaluation, the judge, Claude 3.5 Sonnet, marked incorrect an answer that covered only schema definition, error handling and testing.

**Latency metric.** The proposal reports time to first token (TTFT) under the label "latency". TTFT measures how long the model takes to generate the first token of a response, which makes it one component of overall latency. It matters when evaluating model performance, so keep it, but label it as TTFT.